`forward_bugs_to_engineering` is the id of an example action template in the email-agent demo of the anthropics/claude-agent-sdk-demos repository, defined in that demo's Actions Specification (v2). An action is a specific operation that a user triggers with one click in the chat interface. This TypeScript template is named "Forward Bug Reports to Engineering", uses the 🐛 icon and lives at `agent/custom_scripts/actions/forward-bugs-to-engineering.ts`. It passes customer bug reports on to the engineering team with a priority assessment and reproduction steps.

```typescript
id: "forward_bugs_to_engineering",
name: "Forward Bug Reports to Engineering",
description: "Forward customer bug reports to the engineering team with priority assessment and reproduction steps",
icon: "🐛",
```